**I set `debug_stderr` to a log file and it stays empty**

*An old snippet of mine routes CLI error output through `debug_stderr` in the Python Agent SDK. Did I open the file wrong?*

The file isn't the problem. `debug_stderr` in `ClaudeAgentOptions` is deprecated, and the SDK ignores whatever value you give it. To receive stderr output from the Claude Code CLI, use the `stderr` option instead. It takes a callback of type `Callable[[str], None] | None`, meaning a function that accepts a string and returns nothing, and it defaults to `None`.

```python
from claude_agent_sdk import ClaudeAgentOptions


def log_stderr(text: str) -> None:
    with open("cli-stderr.log", "a") as f:
        print(text, file=f)


options = ClaudeAgentOptions(stderr=log_stderr)
```